Encrypting and decrypting are gated, while describing the key is not: that is how the AWS KMS key policy for Claude customer-managed encryption keys (CMEK) splits Anthropic's access. The gated half requires the encryption context to carry the organization's UUID:

```json
{
  "Sid": "AllowAnthropicCMEKCrypto",
  "Effect": "Allow",
  "Principal": {
    "AWS": "arn:aws:iam::915198916910:role/anthropic-cmek-client-us"
  },
  "Action": ["kms:Encrypt", "kms:Decrypt"],
  "Resource": "*",
  "Condition": {
    "StringEquals": {
      "kms:EncryptionContext:anthropic:org_uuid": ["<ORGANIZATION_UUID>"]
    }
  }
}
```

The unconditional half grants `kms:DescribeKey` to that role in its own statement, named `AllowAnthropicCMEKDescribe`.